`user_usage_report` and `user_cost_report` are the endpoints of the Claude Enterprise Analytics API that show tokens and cost by user. Their counterparts, `usage_report` and `cost_report`, show totals over time instead. The `user_` prefix therefore marks the per-user pair. All four endpoints were announced in public beta on May 7, 2026.